A 300-token classification prompt sent to Claude Haiku 5.5 is too short to cache, while a 600-token prompt is long enough. The dividing line for `claude-haiku-5-5` sits at 512 tokens. That figure is the model's minimum cacheable prompt length for prompt caching, the Claude Platform feature that bills cache reads below the base input price.